**Q: New to Claude Tag here. What's the very first thing I type to get it sorting requests in our Slack channel?**

Start by adding Claude to the channel, if it isn't there already:

```text
/invite @Claude
```

Then give it a standing role, an instruction that keeps applying to future requests, with a message like this:

```text
@Claude remember for this channel: when someone tags you on a request, check whether it duplicates something already reported, answer it directly if the answer exists, and otherwise route it to the right owner with a one-line summary. Track recurring themes.
```

That role message is the first of two triage setup messages. The second one schedules a weekly rollup of the channel's requests.